**Q: There are so many Zoom Video SDK samples for Windows that I don't know where to begin. What order should a newcomer go through them in?**

A: The samples guide in the Zoom plugin for Claude, part of Anthropic's knowledge-work-plugins repository, recommends a five-step learning path:

1. VSDK_SkeletonDemo, the minimal code to join a session.
2. VSDK_getRawVideo, which captures raw video.
3. VSDK_getRawAudio, which captures raw audio.
4. VSDK_sendRawVideo, which injects custom video.
5. VSDK_sendRawAudio, which injects custom audio.

The path begins with joining a session, then covers reading media out of it, video before audio, and ends with sending your own media into it, again video before audio. The samples are Zoom's official ones, kept at https://github.com/zoom/videosdk-windows-rawdata-sample.